After a bakery announced new opening hours, dozens of comments piled up, some cheerful and some annoyed. Lucía, the owner, wants help sorting them and wording her answers, but she insists on reading and posting every reply herself.

That arrangement matches social-community-reply-drafts, a skill in the Social Posts Skills - Automations.app plugin on the Claude marketplace. By its listing, the skill triages supplied comments, meaning Lucía provides the comments and it sorts them. It then drafts respectful public replies for a human to review, or suggests a private follow-up. The listing sets a clear limit: the skill does this "without sending or moderating content." Nothing gets posted, hidden or removed by the skill. Lucía would supply the comments, check each draft, and decide for herself what to publish or send privately.